**We're Vanta customers, so I assume we can just switch on the Claude integration today?**

Not necessarily. Vanta's integration with the Claude Compliance API is in beta and is available only to select Vanta AI Governance customers who use Claude Enterprise. General availability is planned for January 2027.

For customers who have it, Vanta uses the Compliance API to build an AI inventory inside its AI Governance product. The inventory draws on Claude Enterprise chats and on Claude Code and Cowork sessions. Compliance teams use it to monitor Claude usage and to produce audit-ready reports against their policies and controls. Your organization's Primary Owner also needs to enable the Compliance API in Claude Enterprise.